Every Monday a chief of staff must turn the past week's customer calls into one report for several departments, and it takes him most of the day. OpusClip's weekly revenue report, described in Anthropic's case study, does a similar job in about 15 minutes using Claude Code in two steps. First, a custom Zoom MCP server, a connector the team built with Claude Code, automatically pulls all external call transcripts, and Claude Code spawns parallel subagents that distill each call into a structured summary. Then a second session gathers those summaries along with data from HubSpot, Linear, and internal call transcripts. It writes an eight-section executive brief containing coaching briefs per rep and sections tailored for product, marketing, and GTM (go-to-market).